**`fallbacks` and `speed: "fast"`: conditional removals**

`fallbacks` and `speed: "fast"` each have a condition that decides whether they stay in your own retry of a refused Claude request.

| Field | Remove it when |
| --- | --- |
| `fallbacks` | The retry sends a credit token |
| `speed: "fast"` | You don't have fast mode on the fallback model |

A credit token redeems fallback credit. On a retry that redeems it, change only what the rules on fields that must match allow.